**Q: We're changing the architecture while we port, not just the language. Does that affect the stress-test stage of the code-migration skill in Anthropic's Claude Code Migration Kit?**

It does. Before running `prompts/03-stress-test.md`, the skill tells Claude to check the §0 posture in the rulebook (`migration/RULEBOOK.md`). If the migration is a redesign, the skill declares the bakeoff invalid. Claude is to substitute adversarial design-doc review and tell the human why. The kit's README says it defaults to structure-preserving migrations, meaning the same architecture and data structures in a new language, and warns that when you redesign, parts of the kit change and one part becomes invalid.